**Q: What order does escalation-flagger run its checks in when picking an approver?**

The escalation-flagger skill in the commercial-legal plugin of anthropics/claude-for-legal asks three questions in sequence and moves on only when the answer is no.

1. **Automatic trigger:** if the issue is an always-escalate item, it goes to the person named for that trigger.
2. **Contract value:** if the value is above the reviewer's threshold, it goes to whoever has authority at that dollar level.
3. **Term deviation:** if the term is outside all documented fallbacks, it goes to whoever can approve non-standard terms.

When all three answers are no, the reviewer can approve and no escalation is needed.